# KoalaFix: Questions and Answers

**What is KoalaFix, and who is it for?**
KoalaFix is a connector in the Claude marketplace. It supplies one shared memory to a software team that works with more than one AI tool, and the intended team size is 3 to 15 people.

**Which tools does the connector include?**
There are ten. In alphabetical order they are `docs_read`, `docs_search`, `open`, `recall`, `remember`, `save`, `settle`, `share`, `verify` and `work`.

**Can it explain how to use KoalaFix?**
Yes. Two of the ten tools, `docs_search` and `docs_read`, search and read help pages. They answer "how do I..." questions, drawing on KoalaFix's own docs.

**Will it import memory from another assistant?**
KoalaFix does not fetch memory exports from other services. A user who pastes an export from another assistant gets it saved as a private note. Searching private memory finds that note and retiring it hides it. Erasing the original deletes the note together with any team copies.

**What does KoalaFix store, and for how long?**
According to its marketplace listing, KoalaFix keeps what users and their agents save. When a team search finds nothing, the topic of that search is held for 14 days, with secrets removed. A record of which facts each person was shown is held for 90 days.